**Restrict who can use Claude, in shared Grid channels**

The Claude Tag access toggle, labeled **Restrict to roles with Claude Tag access** on Enterprise and **Restrict to your organization** on Team, limits Claude to people in your Claude organization in channels shared across Slack Enterprise Grid workspaces. It checks each sender's Claude account or role, whichever workspace they post from. Members of your paired workspaces who lack one lose access too. An Owner changes it under **Access** on the **Advanced** tab of **Claude's access > Channels > Slack**.